Dana leads developer enablement and wants to see what people ask Claude Code so she can plan training sessions. Her logs show how long each prompt was, with no wording at all.

Claude Code's OpenTelemetry export records only prompt length by default. One variable adds the text:

```bash
export OTEL_LOG_USER_PROMPTS=1
```

After that, each `user_prompt` event carries the prompt text in two attributes, `prompt` and `prompt_text`. If Dana later drops or masks the text by attribute name in her collector, the rule has to name both, or one copy gets through. With tracing on, there is a third location: the `claude_code.interaction` span holds the prompt text in its `user_prompt` attribute.

The variable also serves as the fallback for response text when `OTEL_LOG_ASSISTANT_RESPONSES` is unset.